**Q: My MCP server has to read files on the user's computer, so everyone who wants it will need Node or Python installed first, correct?**

Not if you ship it as an MCP Bundle (MCPB). An MCPB packages a local stdio Model Context Protocol (MCP) server together with its runtime in a single `.mcpb` archive, so users can install it without setting up Node or Python. This is the path to use when the server must touch the user's machine, such as reading local files, driving desktop apps, or talking to localhost services. In the `mcp-server-dev` plugin, the `build-mcp-server` skill hands off to `build-mcpb`, which does the packaging.